`group_by[]=user_profile_id` on the usage endpoint of the beta Usage and Cost Analytics API breaks usage down by user profile, on the Claude API and Claude Models on Google Cloud (Anthropic managed). Send it with `limit=1000`, without `time_bucket_width`, over a short, recent range such as one day. Each user profile with usage gets a row, and one more row with a `null` `user_profile_id` covers usage that named none. Page through the full report, then compare that row's `requests` with the total of all rows.

```text
group_by[]=user_profile_id&limit=1000
```